**Q: We're about to change only the model setting in our config. The prompt code stays untouched, so Claude's caching behavior can't change, right?**

It can, in either direction, because each Claude model has its own minimum cacheable prefix length. Take a 3K-token prompt with a `cache_control` marker. Claude Opus 5, Opus 4.8 and Sonnet 4.6 cache it. Opus 4.6 and Haiku 4.5 require 4096 tokens and skip it silently, with no error.

A move can also switch caching on. Opus 4.8 needs 1024 tokens and Claude Opus 5 needs 512, half as many, so a marked prompt of around 800 tokens that never cached on Opus 4.8 begins creating entries on Claude Opus 5. Compare your prefix length with the target model's minimum before the swap.